**Pairing session: a phase with no threads**

Two developers are looking at a finished dynamic workflow run in Claude Managed Agents (beta), using the TypeScript SDK. Their agent wrote the workflow itself, and the run moved through phases that hand work to threads.

**Ines:** The second phase opened and no thread was created while it was open. I'd change our client code and try again.

**Tomas:** The timings show when phases and threads ran. They don't show what the workflow had them waiting for, so I want the workflow read before we touch the client or the agent. A phase with no thread is a known reason to read it, along with inconsistent results between runs and the first run after a system prompt change.

**Ines:** That costs a turn. Can the events tell us anything first?

**Tomas:** Quite a lot, with no paid turn. The phases are in `workflow_run.created`. Each thread's first input is an `agent.thread_message_received` event on that thread's own stream. For agents the workflow defined, the prompt is the `system` on the thread's `agent`. Put together, they show the split of the work and each thread's opening instructions.

**Ines:** Read those, then. No run is open and the work is done, so I approve the paid turn as well.

Tomas sends the request once, by hand:

```typescript
await client.beta.sessions.events.send(session.id, {
  events: [{
    type: "user.message",
    content: [{
      type: "text",
      text: "Print the workflow that you started the run with, word for word, in one code block. Do not start another run.",
    }],
  }],
});
```

**Tomas:** The reply will be the agent's own copy, so we check its phase names against `workflow_run.created` before relying on it.